The `rubric` attribute of a `user_define_outcome` initial event, on the Anthropic Terraform provider's `anthropic_beta_deployment` resource, states how to grade the outcome the agent produces. It comes in two forms. A file reference uses `file` with `file_id`, the ID of the rubric file. The text form uses `text` with a `content` string.

```terraform
# file reference
rubric = { file = { file_id = "..." } }

# text
rubric = { text = { content = "Totals match the orders." } }
```